**Procurement wants the release status of Claude's refusals and fallback on each platform we might buy through. Is it stable everywhere?**

It's marked stable on seven platforms:

- Claude API
- Amazon Bedrock
- Amazon Bedrock (bedrock-runtime)
- Claude Platform on AWS
- Claude Models on Google Cloud (Anthropic managed)
- Claude Models on Google Cloud (Google managed)
- Microsoft Foundry

A refusal is a request declined by a safety classifier, and fallback is resending it to another model. Add a caveat for procurement: two of the three ways to retry are still in beta. Those are server-side fallback, where the API retries inside one request, and client-side fallback, a single setting on the SDK client. The third way is a retry you write yourself.